**Collecting text, tool names and the final result from a stream**

A scheduled review pass needs to show what the agent said, note which tools it reached for, and keep two values: the session id that the next run resumes and the structured reply. With the Claude Agent SDK for Python, the text and tool calls arrive as content blocks of `AssistantMessage` objects, while `session_id` and `structured_output` are on the closing `ResultMessage`. All of them stream from one loop, shown below. The Claude Cookbook's scheduled repository reviewer wraps that loop in a runner called `run_review`.

```python
async for message in query(prompt=prompt, options=options):
```